If a website doesn't mark an input as a one-time code field, a code entered there can't be hidden from Claude. The marking comes from how the site is built, and it is the condition for hiding the code at all, so a person shouldn't count on concealment. This limit matters when someone takes control of the cloud browser, Claude's browser on Anthropic's servers, which is in beta with a gradual rollout to Pro, Max, and Ultra.